Subtracting the start from the end gives the number of text blocks that a Claude Messages API search result citation covers. A start of 1 and an end of 2 means one block, the second in the result's `content` array, since counting begins at 0 and the end position is left out. A start of 0 and an end of 2 would mean the first two blocks, joined together in `cited_text`. These values are the `start_block_index` (inclusive) and `end_block_index` (exclusive) fields of a `search_result_location` citation.